So that lawyers can hold on to their file format, formatting, and working habits, one legal AI product does its work in the contract itself: agents find issues, negotiate terms, and make revisions within Microsoft Word. Alongside this, a drafting tool brings back wording the team has previously used, and chat responses carry citations that a lawyer can verify. The central piece is Spellbook's Word add-in, which the company's CEO, Scott Stevenson, calls "kind of like Claude Code, but for contracts."